Three parts make up a downloaded transcript of a Claude session that ran on a user's machine. The `data` array lists `compliance_local_session_message` objects, `next_page` drives pagination, and `session` wraps metadata with the type `compliance_local_session`. A Claude Enterprise organization requests it from the Claude Compliance API as in this cURL call:

```bash
curl --fail-with-body -sS \
  "https://api.anthropic.com/v1/compliance/apps/sessions/local/clls_01HxKpLmNoPqRsTuVwXyZaBc/messages" \
  -H "x-api-key: $ANTHROPIC_COMPLIANCE_ACCESS_KEY" \
  -H "anthropic-version: 2026-10-21"
```

An Admin API key gets 403 Forbidden here. The credential that works is a Compliance Access Key scoped `read:compliance_user_data`.